The `max_tokens` limit in the beta Claude Messages API (`POST /v1/messages`) applies per call to the requested model, not per request. This matters for requests that use server tools, because such a request can call the model more than once. Each of those calls is subject to the limit separately. As a result, the `usage.output_tokens` figure for the request can be larger than the `max_tokens` value that was sent.